**Choosing and monitoring `prefix_mismatch_behavior`**

`prefix_mismatch_behavior` sets how Claude Fable 5.2 reacts when content preceding a thinking block has changed. Left alone, it is `"error"`, and the request gets a 400. The alternative, `"drop_block"`, needs the `thinking-binding-controls-2026-08-01` beta header and discards the affected blocks so the request continues. It is meant only to bridge the time spent fixing history edits, because dropped blocks can raise output tokens. Whichever value production uses, keep watch on the 400 errors or on the `input_transformations` entries.